**Okay, so I typed a short feature idea into `/feature-dev` and now it's asking me a whole pile of questions before writing anything. I'm new to this. Can I get it to ask less?**

You have reached Phase 3, Clarifying Questions, whose goal is to fill gaps and resolve ambiguities. The README of the Feature Development Plugin (feature-dev), in Anthropic's `claude-plugins-official` repository, offers three remedies when this phase asks too much.

First, make the initial feature request more specific. Second, give context about your constraints upfront, so the workflow does not need to ask for them. Third, if you truly have no preference on a point, answer "whatever you think is best". That last reply is meant only for cases where you really do not mind, and the README's best practices also advise answering clarifying questions thoughtfully, since Phase 3 prevents future confusion.